Months after launching a rules-lookup assistant, a board-game publisher's developer has to run provisioning again and cannot remember the tunnel's ID. The first run created the tunnel without one being typed, and she fears that leaving it blank again will produce a second tunnel.

For MCP tunnels on Claude Platform (research preview), `setup init` creates a tunnel when neither `--tunnel-id` nor `TUNNEL_ID` is supplied, with one exception: if a tunnel ID is already stored in the output destination, a re-run reuses it. The destination is whatever `--output` names, either `dir:/path` or `k8s-secret:NAME`.

She repeats the command against the original destination:

```bash
docker compose run --rm setup init --api-url "$API_URL" --output dir:/path
```

The reuse depends on the stored ID. A destination that holds none leads to a new tunnel, unless an ID is passed explicitly.